**`resources` on `POST /v1/sessions`**

`resources` is an optional array in the body of Create Session, the beta Claude API endpoint that creates a Managed Agents session. It lists resources to mount into the session's container. Three kinds of entry are accepted: GitHub repositories (`BetaManagedAgentsGitHubRepositoryResourceParams`), files (`BetaManagedAgentsFileResourceParams`) and memory stores (`BetaManagedAgentsMemoryStoreResourceParam`). The container's configuration itself comes from the environment named in `environment_id`.